**`run_tests` and `list_packages`: a slow tool and a quick tool**

`run_tests` is the slow tool in Anthropic's Python example of async tools on the Claude Messages API. A call to it starts the work in the background and gets an immediate running result:

```python
{
    "type": "tool_result",
    "tool_use_id": tool_use_id,
    "content": f"Started the tests of {package}. They are still running.",
    "status": "running",
}
```

`list_packages` is the quick tool. Its call gets an immediate final result with the content `"api, web"`, even while tests are in progress. Both tools are stand-ins, and the slow one sleeps for 10 seconds.